**Can a hillclimb report show both what changed in the latest round and everything that has changed since the start?**

Yes. In the hillclimb/v2 `state.json` schema, a `Variant` (one version being compared) has an optional `diffs` object holding two arrays. `incremental` compares vN with vN-1 and comes from `change.patch`. `cumulative` compares vN with the baseline and is recomputed from snapshots. Both arrays hold entries with a `rel_path` string and a `unified_diff` string:

```ts
diffs?: {
  incremental: [{ rel_path: string, unified_diff: string }],
  cumulative:  [{ rel_path: string, unified_diff: string }],
}
```

For a variant `v3`, read `incremental` to see the step from `v2`, and read `cumulative` to see the total distance from the baseline.